**I supplied my own protocol template. Does Step 4 of the clinical-trial-protocol skill use `template_source` to decide which file to open?**

No. In Step 4 of the clinical-trial-protocol skill from Anthropic's anthropics/healthcare repository, the file to open is given by `protocol_template`. Claude reads both `protocol_template` and `template_source` from `waypoints/intervention_metadata.json`, but they do different jobs. The `protocol_template` field stores the path to the template, which is either `assets/[name].md` or a path that the user provided, and Claude reads the file at that path. The `template_source` field holds `"directory"` or `"user_provided"` to record where the template came from, and it is for logging and debugging only. Your own template is therefore found through the path in `protocol_template`.